**We're planning a private preview with about 30 customers before publishing our Sign in with Claude app. Can they all sign in while it's in testing?**

Not all of them. A new OAuth app starts in testing, where only the people on its **Test users** list can sign in, and that list holds 10 people at most. The app's creator is already a test user.

Anyone else who tries sees a message that the app is in testing. If that person then returns to your app, it receives `access_denied`, so handle that value in your callback. To reach 30 customers, publish the app; once its status is **Active** after approval, any Claude user can sign in. Sign in with Claude itself is in beta.